**Q: Which Claude Code version do I need for `PreSkillShellCommand`? Some of the team use the desktop app and some use VS Code.**

You need v2.1.332 or later, and that requirement includes the desktop app and the VS Code extension. `PreSkillShellCommand` is the hook event that runs before an injected command, a shell command that executes while a skill loads.

Update first and add the hook second. Earlier versions run injected commands without calling the hook, so a blocking script gives no protection on a machine that is behind. To make sure nobody stays on an older build, enforce a minimum version with `requiredMinimumVersion`.